Months after launch, the team behind a construction estimating product decides that it wants refresh tokens. Its contractors already approved the app under the `billing:attribution` scope, and the database holds a connection ID for each. The developer assumes that asking for more will extend those same connections.

In Linked billing, the Claude API beta that bills requests to a customer's Claude organization, it works differently. Adding the `offline_access` scope for a customer who is already linked creates a new connection, and that connection replaces the earlier one. A connection is the link between the customer's organization and one of the developer's user profiles.

She turns on **Offline access** for the app and sends `billing:attribution offline_access` in the pushed authorization request. After the contractor approves, she stores the connection ID and OAuth tokens from the new code exchange.